**Experiment plan: comparing Haiku, Fable and Mythos models with thinking**

*Goal.* Find out how thinking, the reasoning Claude performs ahead of its answer, affects quality and cost on our code-maintenance workload in the Messages API.

*Candidates.* All of these support thinking:

- Haiku: `claude-haiku-5-5` and `claude-haiku-4-5-20251001`
- Fable: `claude-fable-5-2`, `claude-fable-5-1` and `claude-fable-5`
- Mythos: `claude-mythos-5-2`, `claude-mythos-5-1`, `claude-mythos-5` and `claude-mythos-preview`

*Platform.* We run the trial on the Claude API, where the thinking feature has stable status. It has the same status on Microsoft Foundry, Claude Platform on AWS, Amazon Bedrock, Amazon Bedrock (bedrock-runtime), and Claude Models on Google Cloud, whether Anthropic managed or Google managed. Thinking is eligible for zero data retention (ZDR), subject to restrictions for Covered Models.

*Prompt sets.* Set A contains routine requests, such as explaining a one-line function. Set B contains hard, multi-step bugs. Each candidate receives both sets with its default thinking behavior first.

*What would make us adjust thinking.* We look for two signals:

1. Set B gets shallow answers. Hard questions answered superficially call for more reasoning, so we raise effort, the setting that governs how readily and how deeply Claude thinks.
2. Set A costs more than it should. Paying for reasoning that routine requests don't need calls for less, so we lower effort.

*Reporting.* Record each result under its full model ID, because a finding for `claude-fable-5-2` doesn't transfer automatically to `claude-fable-5` or to any Haiku or Mythos model.